To have Zoom recordings downloaded automatically into storage you own, for example S3 or GCS, the partner-built Zoom plugin for Claude combines two skills: `zoom-webhooks` plus `zoom-rest-api`. Fetching recordings and getting their transcripts calls for that identical pair. The plugin's `zoom-general` skill, in the anthropics/knowledge-work-plugins repository, names these scenarios Recording Download Pipeline and Recording & Transcription, respectively.